`web_fetch` and `web_search` react differently to a host that is off the list in Claude Managed Agents. The list in question is `allowed_hosts`, which applies to both tools when the environment's network policy is `limited` (deny by default). Calling `web_fetch` on a URL whose host is not matched returns an error result to the agent. `web_search` omits results that come from unmatched hosts.